The Fulfil connector does more than let Claude answer questions about Fulfil, an ERP for growing e-commerce brands; it also lets Claude do work there. Claude can confirm a sale, create or update a record, or move a document through its workflow. According to the Claude marketplace listing, these writes follow the same permissions and workflow rules as the Fulfil app.